`event.evaluated_permission === 'allow'` is the condition for running a Claude Managed Agents custom tool call directly. An orchestrator (the process reading the session's SSE stream) tests it on each `agent.custom_tool_use` event before using its host-side credentials. Events evaluated as `ask` or `deny` stay out of this branch and need separate handling. In TypeScript:

```ts
for await (const event of stream) {
  if (event.type === 'agent.custom_tool_use' && event.name === 'linear_graphql' && event.evaluated_permission === 'allow') {
    // execute the call with the host's key
  }
}
```